Every request that Tomás sends to his company's reporting agent ends with a pasted paragraph about who will read the answer and how it should sound. He is an operations analyst, and the readers change from week to week. Custom output styles in the Claude Agent SDK replace that habit: they let an agent adapt its communication style for different audiences and stakeholders.

The Claude Cookbook's chief of staff example, written in Python, defines its styles in `chief_of_staff_agent/.claude/output-styles` and selects one by name per query. Its final demo picks the executive style through the project's own `send_query()` helper:

```python
from chief_of_staff_agent.agent import send_query

result, messages = await send_query(
    "/budget-impact hiring 3 senior engineers.",
    output_style="executive",
)
```

Here `"executive"` names a custom style defined in that folder. Tomás can define the styles his readers need there and change only the `output_style` argument.